**Q: Half my lab rolls their eyes whenever AI comes up. Honestly, I think they have a point after the tools we've been handed before. Does Anthropic's life sciences guide see it that way?**

Yes. Anthropic's Enterprise AI Transformation Guide for Life Sciences calls this skepticism legitimate. It notes that scientists, bioinformaticians and regulatory specialists have seen plenty of tools that promised to make their lives easier and added burden instead. That history, the guide says, deserves a direct response from leaders. It holds that honest engagement builds credibility, and that scientists respect leaders who flag the hard parts early instead of overpromising. Your colleagues' doubts are something the guide expects leadership to answer openly.